**Minimum Python version for the Claude Agent SDK**

Python 3.10 is the lowest version that works with the Python Claude Agent SDK, because the SDK writes union types in the `X | Y` form. Anyone following anthropics/agent-sdk-workshop can see what they are running with `python --version`. If it reports 3.9 or below and newer interpreters are installed, naming one directly (`python3.11`, `python3.10` and so on) gets around the old default. The symptom that usually points to an outdated interpreter is a "SyntaxError" on launching the workshop's `agent.py`.